`name`, `model` and `tools` can make up the entire top level of a `POST /v1/agents` body for a restricted agent in Claude Managed Agents (beta `managed-agents-2026-04-01`). `default_config` and `configs` are nested one layer down, inside the toolset entry. The `auto` policy below can pause a call for approval, which should be answered `deny` on an unwatched run and never `allow` every time.

```json
{
  "name": "Restricted Agent",
  "model": "claude-opus-5-6",
  "tools": [
    {
      "type": "agent_toolset_20260401",
      "default_config": { "enabled": true, "permission_policy": { "type": "auto" } },
      "configs": [
        { "name": "bash", "enabled": false },
        { "name": "web_fetch", "enabled": false },
        { "name": "web_search", "enabled": false }
      ]
    }
  ]
}
```